The deployment checklist for a museum's exhibit-label drafting agent covers packages, environment variables and a dedicated service account. It says nothing about the folder in which the agent's tools will work, and the volunteer maintaining it assumes that the folder will appear on its own.

A webhook-triggered self-hosted worker for Claude Managed Agents (beta) needs that folder prepared in advance. Before starting the webhook handler, create the working directory on the handler host and make sure the user that the handler runs as can write to it. Anthropic's samples use `/workspace`, which the Python SDK takes as `workdir`:

```python
client.beta.environments.work.worker(workdir="/workspace")
```

On macOS, `mkdir` can't create `/workspace` because the root volume is read-only. Create `~/workspace` there and pass the full path that `echo ~/workspace` prints, since the SDK doesn't expand `~`.